No partial answer arrives when the Claude Messages API refuses a stale thinking block: the call ends in HTTP 400 with nothing generated, and an identical resend ends the same way. Picture a harness on Claude Mythos 5.1, a model with preserved thinking, that truncates old turns and then replays a later thinking block. The block fails the prefix check, which compares the history you sent with the history recorded in the block's `signature`. The setting that produces this refusal is `prefix_mismatch_behavior` with the value `"error"`, placed under `thinking.block_binding` and sent with the beta header `thinking-binding-controls-2026-08-01`.